**Matching a refusal to its cause**

When a request to register an Amazon S3 bucket for customer-owned storage (Enterprise Frontier Safeguards, or EFS, in beta) is refused, the cause may be one of several. A message directing you to your Anthropic account team means your organization may send these Admin API requests but hasn't been approved for the feature. A bucket that Anthropic already has on record is another possible reason. If customer-owned storage simply isn't available to your organization, you will see `organization_not_eligible` in `error.details.error_code`. Other causes are possible too.